The MCP Server Card is a proposal, numbered SEP-2127, for discovering a Model Context Protocol (MCP) server over HTTP. As described in SEP-2575 (created 2025-06-18), it defines a document at `.well-known/mcp.json`. Three properties make it well suited to HTTP: no auth is required, it is cacheable, and it is indexable. It overlaps with the `server/discover` RPC of SEP-2575, and the two should be aligned on content where applicable. SEP-2575 is a historical record, so check the current MCP specification for authoritative requirements.